**The Resources tab in MCP Inspector**

The Resources tab in MCP Inspector reads resources from a Model Context Protocol (MCP) server. Resources are data that the server exposes for direct inclusion in prompts. In the example from Claude Academy's Vertex AI course, reading `docs://documents/report.pdf` in this tab returns two things: the `mimeType`, whose value is "text/plain", and the text of the report.